**Does keeping `~/.claude` in git give plugins a version?**

It doesn't. Claude Code never takes a plugin's version from a repository that merely encloses the install path, and a git-managed `~/.claude` is such a repository. Consider a local-directory plugin with no `version` field in its manifest or marketplace entry, where the plugin directory and the marketplace are both outside git repositories of their own. An `npm`-source plugin with no `version` field in either place ends up the same way. Claude Code gives both the version `unknown`.